**Q: Which Claude Desktop keys became deliverable from a bootstrap server in v1.25927.0?**

In its changes for third-party (3P) deployments, Claude Desktop v1.25927.0 (2026-08-04) allowed a bootstrap server to deliver these keys:

- `disableDeepLinkRegistration`
- `microsoftAuthBroker`
- `userContentRendererUrl`
- `inferenceFoundryTenantId` and `inferenceFoundryClientId`
- `inferenceCredentialHelper`, with its TTL, timeout, and silent-refresh keys
- `inferenceBedrockProfile`, `inferenceBedrockAwsDir`, and `inferenceBedrockAwsCliPath`
- `inferenceVertexCredentialsFile`

Expect one extra step for some of them. The keys that name a local executable go through the user consent prompt, which asks each user once when the bootstrap configuration includes settings that run local commands.